**Reviewing our Claude eval means hunting through folders for each case's screenshot and generated file. Can the claude-api skill's report just display them?**

It can show images, screenshots and generated files inline. Save each one as a sidecar file, meaning a separate file stored with the eval output, and reference it through the structured `attachments` slot.

Where the reference goes depends on the file's direction. An input, such as the screenshot given to the app, is referenced on that case's row in `results.jsonl`. An output, such as a file the app generated, is referenced on the relevant turn in `traces/<id>_rep<k>.json`, where `attachments` is an optional field alongside `role` and `content`. A case with both an input screenshot and a generated file uses both places.